Before his holiday shopping, a warehouse supervisor named Kwame plans to spend an evening brainstorming presents from scratch. His family texts him constantly, though, and some of those threads probably contain wishes he has long forgotten. A better order is to check the messages first. In Claude for Desktop on a Mac, Kwame adds the "Read and Send iMessages" extension, which lets Claude search his messages. Then, ahead of any brainstorming, he asks Claude to look for gift hints, for instance: "Look through my messages for anything my family said they wanted." The reason to start here is that the perfect idea may already be buried in a conversation from months ago, such as his son texting about a new album he loves. After that, Kwame can ask Claude for ideas for whoever is still uncovered.